The second model in a client-side refusal retry validates the incoming Claude API request as usual. Being a retry earns the request no special treatment, so its settings have to fit the model that now receives it. When your code moves a declined request from `claude-haiku-5-5` to `claude-sonnet-5-5`, check the settings against `claude-sonnet-5-5`. Claude Platform's list titled Settings to change in your own retry covers what to review.